**How do I switch Claude Code Projects off for our whole organization, and will people lose access to what they have?**

For a Team or Enterprise organization, go to **Organization settings > Projects** (claude.ai/admin-settings/projects) and turn off the **Project coordinator** setting. That disables Projects, the public beta feature where Claude coordinates tasks as parallel threads.

Members keep partial access. They can still open, read, pause, archive, and delete their projects, but they can't send messages or start threads. Where the message box was, they see a message such as "Project coordinator is off for your organization. Ask your admin to turn it on."

Threads that are already running aren't interrupted when you flip the setting.